The Carta CRM plugin, found in the Claude marketplace on claude.com, supports four actions on records held in the Carta CRM: search, add, update and enrich. These actions cover six kinds of records, namely investors, companies, contacts, deals, notes and fundraisings. Users carry them out conversationally, and the plugin works via the Carta CRM MCP Server.